# How to Give an MCP Proposal Its Best Chance

A Specification Enhancement Proposal (SEP) is the way to propose a change to the Model Context Protocol (MCP). Maintainer review time is scarce, so the preparation done before submitting affects how quickly a SEP moves. These steps follow the MCP roadmap as updated on 2026-11-16.

**1. Find the priority area.** Work out which roadmap priority area the idea belongs to. Two examples:

- *Agentic Messaging Primitives*, the first area, covers messaging beyond request and response, meaning work that runs for minutes, servers that push, results that stream, and a way to steer work mid-flight. Caitie McCaffrey, Clare Liguori and Peter Alexander are its Core Maintainers.
- *HTTP-Native Transport Unification and Hardening*, the second area, aims for a single transport model with standard HTTP practice on top. Kurtis Van Gent and Nick Cooper are its Core Maintainers.

**2. Compare the idea with the area's listed items.** Those items are the deliverables prioritized for this roadmap period. An idea that is missing from the list can still fit, because the rest of each area is open scope where Working Groups are expected to define and contribute more work.

**3. Talk to people.** Raise the idea with the relevant Working Group. Anyone interested in contributing can also reach an area's named Core Maintainers on Discord.

**4. Submit with backing.** Bring the Working Group's support along with the proposal. The fastest SEPs have a Working Group behind them and a clear line to the roadmap.

**What to expect.** A SEP inside a priority area receives expedited review and has the best chance of acceptance. One that falls outside every area is not rejected automatically, though its author should expect a longer queue and must meet a higher bar for justification.